# Dashboard, Agent and CI Compared in Verifiable React

Three consumers use the verification system in Verifiable React, the todo app from phase 3 of the "How We Claude Code" workshop sample in Anthropic's anthropics/cwc-workshops repository. They differ in how they start a run and share the code that performs it.

| Consumer | Entry point | Form of the result |
|---|---|---|
| Dashboard | The "Run all" button at `/verify` | A verdict grid |
| Agent | `window.__verify.runAll()` | Returned results |
| CI | `bun run verify` | A vitest matrix |

**Where each one runs.** After `bun install`, the command `bun run dev` serves the app at http://localhost:5199 and the dashboard at http://localhost:5199/verify. The CI path is headless: `bun run verify` executes the full verification matrix with vitest and jsdom. Type checking is a separate command, `bun run typecheck`.

**What the agent has.** Machine consumers get `window.__verify`, a structured and versioned API:

```js
__verify.manifest()       // every unit × fixture × verifier
__verify.current()        // structured result for what's mounted
await __verify.runAll()   // run the full matrix, return results
```

A unit is a registered component or feature, a fixture is a named, reproducible render configuration, and a verifier is a pluggable inspector of a mounted unit. The dashboard renders this same data for people, so human and agent see the same truth.

**What all three share.** Each consumer calls `runFixture()`, and the runner proceeds through mount → act → verify → verdict. Verdicts are always `PASS`, `FAIL`, `BLOCKED` or `SKIP`, and individual checks are marked `ok`, `fail`, `warn` or `probe`.

**The principle behind the arrangement.** The README describes verification as "runtime observation at the surface," meaning that you run the thing, drive it and read what it actually shows. In its view tests and typechecks are CI's job, while a verifier confirms that the real artifact behaves.